**A client holds up OpenAI's number**

A freelancer pitches a Claude-based tool that drafts inspection summaries for a construction firm and shows a GDPval score from Anthropic's cost-and-intelligence guide. The client has seen a published GDPval result that doesn't match and asks which is wrong.

Neither has to be. GDPval was published by OpenAI in 2025 as "GDPval: Evaluating AI Model Performance on Real-World Economically Valuable Tasks". It grades knowledge-work deliverables against task rubrics. In Anthropic's run, a Claude model did the grading, so absolute scores may differ from published results.

The freelancer should state who graded, and use Anthropic's figures for comparisons inside that guide, such as one effort level against another, instead of setting them beside outside scores. A trial on several of the firm's past summaries gives the client evidence from its own work.